**Expertise trapped in chat logs despite 100% AI use**

Expertise that had become trapped in individual chat logs was the difficulty at a company where, by the account given for a Code w/ Claude 2026 session, AI use had reached every employee. The description of that session put employee use of AI at 100% and the AI-involved share of production code at 70%. The company was Mercari, and the speaker for the session was Yu Nakai.